The founder of a two-person startup wants to restyle the chat interface from a sample app and sell the result. She asks whether that is allowed and what she owes in return.

The sample is the Claude Managed Agents assistant-ui quickstart in anthropics/claude-quickstarts. Its third-party assistant-ui components, such as `components/assistant-ui/` and `components/ui/`, come under the MIT license, copyright (c) 2025 AgentbaseAI Inc. That license lets any person, free of charge, use, copy, modify, merge, publish, distribute, sublicense and sell copies of the software.

One condition applies: the copyright notice and the permission notice must be included in all copies or substantial portions, so she keeps both in what she ships. The software is provided "as is", without warranty of any kind, and the authors or copyright holders aren't liable for any claim, damages or other liability. These terms cover the assistant-ui components; the quickstart's own code follows the repository's root license.